**Onboarding brief: Fable and Mythos models behind the two Bedrock entries**

Amazon Bedrock and Amazon Bedrock (bedrock-runtime) are separate entries in the availability of keep-tail compaction, and new engineers should treat them separately. The feature condenses a conversation's earlier turns into a summary block and sends the last turns after it exactly as they were. It is in beta on both entries.

**Turning it on.** Beta headers give early access to experimental features and new model capabilities that the standard Claude API does not yet include. This feature needs `compact-2026-09-04`. On bedrock-runtime, the feature is available through the InvokeModel API, and that value travels in the body of the request.

**Coverage of bedrock-runtime.** Start from the Claude API's list for the feature and remove Claude Mythos 5 and Claude Mythos Preview. What remains is the bedrock-runtime list.

**Fable and Mythos compared.**

| Model | Amazon Bedrock | bedrock-runtime |
| --- | --- | --- |
| Claude Fable 5.2 | no | yes |
| Claude Fable 5.1 | yes | yes |
| Claude Fable 5 | yes | yes |
| Claude Mythos 5.2 | no | yes |
| Claude Mythos 5.1 | yes | yes |
| Claude Mythos 5 | yes | no |
| Claude Mythos Preview | no | no |

Neither entry contains the other: Mythos 5 is listed only on plain Bedrock, and Mythos 5.2 only on bedrock-runtime.

**Beyond Bedrock.** A workload that needs Mythos 5.2, 5.1 and 5 on one platform has three options: the Claude API, Claude Models on Google Cloud (Google managed) and Microsoft Foundry (hosted on Anthropic). Mythos Preview narrows that to the Claude API. For Fable, Microsoft Foundry (hosted on Azure) lists none of the three versions. Every other supporting platform lists Fable 5.1 and Fable 5, and Fable 5.2 has plain Bedrock as its one further gap.